**`rbac_role_id` path parameter**

`rbac_role_id` is the single path parameter of Get RBAC Role, a Claude API endpoint in the RBAC Roles API (Claude Enterprise organizations only). Its type is string, and it holds the ID of the RBAC (role-based access control) Role to retrieve. The value replaces the placeholder in the path:

```
GET /v1/organizations/rbac_roles/{rbac_role_id}
```

An ID such as `rbac_role_016J8xVtKpDq3Wy9ZmN2hR4s` is the kind of value it takes.